**What decides a file that Anthropic can't read (Inference hooks)**

If Anthropic must send a file's content to your AI security server and is unable to read it, the server receives no request about that upload. Other files bypass the server too: an oversize one can be refused directly, and one outside file check coverage can go ahead with no frame. For the unreadable file specifically, the decision falls to **Failure handling**, an organization setting in Inference hooks. This Claude Enterprise feature offers file checks in beta.